Marisol runs internal tooling at a logistics company. A seasonal project has ended, and she wants the Claude Tag configuration that was linked to the project's Slack channel unlinked from it, using a script that her team can rerun each quarter.

The Claude API has a beta organization endpoint for this job, Detach Bundle. It detaches a Claude Tag Bundle from a Slack channel or from a whole Slack workspace. The link between a Bundle and a channel or workspace is a Bundle Target, and Marisol's script deletes that target:

```
DELETE /v1/organizations/claude_tag/bundles/{bundle_id}/targets/{target_id}
```

She supplies the Bundle's `capp_` identifier and the Bundle Target's `btgt_` identifier. The same call covers channels and workspaces alike. Her script should expect a 404 if it detaches the same target twice.